# Decision guide: which model gets the new thread after a fallback?

On the Claude API, a message thread (beta) stores your conversation under one model. When server-side fallback has another model answer, the response carries a `fallback_message` entry in `usage.iterations`. You then need a new create request with the full conversation, that response, your next message, and the `server-side-fallback-2026-07-01` beta header. There are two ways to write it.

**Keep asking for the original model.** Leave `model`, `fallbacks`, and every other parameter as they were. The SDK thread helper takes this route. If your requested model answers, the new thread is stored. If a fallback model answers again, you send another full create request on the following turn.

The cost of this choice comes from sticky routing. After a create request or an unthreaded request falls back, the API might, for about an hour, send later create requests for that conversation that include `fallbacks` directly to the fallback model. Your requested model is not tried. None of those turns is stored, and every answered one resets the hour, so you might upload the entire conversation each turn.

**Move to the fallback model.** Copy the `model` value from the `fallback_message` entry into `model` and omit `fallbacks`. The API stores this thread immediately, and the thread remains on that model. Check your parameters against what the fallback model accepts. The fallback attempt might have used settings other than yours, so values carried over from the first request can be rejected.

Pick the first option if returning to the requested model matters more than request size. Pick the second if you want small continue requests again right away. Either way, inspect the new response for a refusal, a schema failure, and a `fallback_message` entry before continuing from its `id`.